The advisor thread's usage is one of two places where Claude Managed Agents (beta) reports the tokens of a consultation, a request from the primary thread to an advisor model for guidance. The session's usage totals are the other. When the session has a session budget, the same tokens count against it at the advisor model's list price. Advisor models aren't offered on Amazon Bedrock.